**First time putting an internal MCP server behind a Claude Enterprise MCP tunnel. What hardening is still left for my team?**

Three tasks on the server side stay with your organization:

- **Require OAuth on each MCP server.** The tunnel doesn't authenticate to your servers, and Claude can call a route on behalf of any member. To limit which members use a server, restrict access on that server.
- **Limit each server's tools** to those that its purpose requires.
- **Restrict network access to the proxy and the MCP servers.** The proxy, which decrypts requests and forwards them along your routes, doesn't authenticate its caller. Any process that can reach it can reach your MCP servers.